The working folder in Claude Cowork is a folder on the user's machine that Cowork reads from and writes back to. For variance commentary, the user drags the needed files into one folder (actuals, prior period, budget and chart of accounts) and then points Cowork at it. A March close folder named `FY26-Close / March` might hold `actuals-mar-2026.xlsx`, `actuals-feb-2026.xlsx`, `budget-FY26.xlsx` and `chart-of-accounts.pdf`, and the finished narrative lands there too.